An integrations developer connects an MCP server to Claude Code and finds fewer tools than the server defines. A teammate who runs the company's gateway wants clients to learn each model's input limit from the model list.

Claude Code 2.1.323 improved both views. The `/mcp` command now shows how many of a server's tools were left out because the API would reject their input schema, and it says why. The developer runs `/mcp`, reads the count and the reason, and knows what the API objects to.

On the Claude apps gateway, `/v1/models` now states `max_input_tokens`, with a condition: it does so for models whose context window is certain on every upstream. The teammate should expect the field for models that meet that condition.